**A ticket asks about someone else's order**

Picture a ticket that names an order ID belonging to a different customer. If the Claude Managed Agents (beta) agent reaches your order API only through your application, the application can compare the order's owner with the ticket's sender before answering. The API key stays in that application too, which removes any need to give the agent `bash` or a credential. Since the operation is read-only and your code checks every call, its permission policy can remain `always_allow`. The piece that makes this work is one narrow custom tool, such as `lookup_order`.